Where you find the endpoint for a Claude deployment in Microsoft Foundry depends on the **New Foundry** toggle. With it off, you are in the classic layout: endpoint details sit under **My assets** in **Models + endpoints**, while deploying starts from **Model catalog**. With it on, go to **Build** in the upper-right navigation, pick **Models** in the left pane, and open your deployment. The endpoint URL is labeled **Target URI** and the API key is labeled **Key**, both on the **Details** tab.